# Launch checklist for a self-hosted worker host

Work through this list before the first Claude Managed Agents (beta) session reaches a `self_hosted` environment. It assumes the SDK's `EnvironmentWorker` (Python, TypeScript or Go), the component that executes the agent's tools on your infrastructure and copies attached memory stores into the sandbox. The `ant` CLI worker does not mount memory stores.

1. **`ANTHROPIC_API_KEY` is unset on this host.** The agent's tool calls run here, and the variable would hand them an organization-scoped credential. Anything that needs the API key, including the work-queue `stats` and `stop` calls, runs on a separate machine.

2. **The worker's user can create directories under `/mnt/memory`.** Prepare the path in advance:

   ```bash
   mkdir -p /mnt/memory && chown <worker-user> /mnt/memory
   ```

   A host that skips this step produces two log messages, `cannot create the memory store's folder` and `the worker host must make this mount path writable`.

3. **The spawn script passes `ANTHROPIC_WORK_SECRET` into each sandbox.** The variable carries the per-session `secret` that a session with memory stores depends on. When the script drops it, the worker fails the work item and logs `the work item carried no sessions token`. Go exposes this condition as `ErrSessionMemoryNoToken`.

4. **A tracer provider is registered in the worker's process**, if you want OpenTelemetry traces of tool calls. A provider registered only in the application that creates sessions doesn't satisfy this condition.

5. **The sandbox can reach the tracing backend.** Egress from a self-hosted sandbox is whatever your VPC or firewall allows, so the route has to be open on your side. Tool spans need both this item and the previous one.